"Revoke an unused certificate" begins by ruling out one harmless explanation for an unknown certificate authority (CA) on a Claude Enterprise MCP tunnel's page: that it is an old CA an install still serves. The procedure is followed together with an Owner (Owner or Primary Owner). If that check leaves the CA unexplained, the organization also carries out the response to a compromised MCP tunnel, and the Owner having revoked the CA does not remove that requirement.